Anthropic's July 16, 2026 guide to code migrations with Claude Code explains why large migrations suit AI agents. The work is parallel, spread across thousands of independent units such as files and crates. The old code serves as a clear spec. Many large codebases include a test suite that acts as a built-in, objective referee. The queue also writes itself, because each compiler or test failure becomes the next item for an agent to fix.